**Q: I think you launch a Zoom Rivet server by awaiting a start call on the client, and with several modules each one gets its own port. Have I got that right?**

Yes on both counts. The rivet-sdk skill in the partner-built Zoom plugin shows the call as:

```js
await client.start()
```

It returns the server handler/address. For apps that use more than one Rivet module, the skill says to assign unique ports, so an app combining `ChatbotClient` and `TeamChatClient` would give each a different one. `port` is among the conditional client options. In the skill's lifecycle, starting the servers follows registering listeners and precedes wiring up the Zoom Marketplace subscriptions.